**A cleanup task that can't be checked off**

While tidying unused settings, a developer on a real-estate listings product finds that Claude Console is recording her organization's activity. No script of hers reads those records, so she adds "switch off recording" to the sprint. The control turns out to be locked.

Her Claude Console organization has Enterprise Frontier Safeguards (EFS), and such an organization can't turn off the Compliance API itself. Two other features, Safety Cases and Access Transparency, need the Compliance API to be on.

For a linked Claude Console organization that has accepted the EFS and Enterprise Data Controls terms, the Compliance page at `platform.claude.com/data-controls/compliance` shows the **Compliance API** toggle locked on. The Admin API's Get Compliance Settings endpoint reports the same thing, with `state.type` set to `enabled`.

If the team still wants it off, the route is its Anthropic account team or Anthropic support at https://support.claude.com.